A finance systems developer is building a table of every Claude Code spending cap his company introduces. For each row he needs the amount, the workspace it belongs to, and what happens when someone hits the cap. So far he has been copying these from administrators' chat messages.

All three are available from the Compliance API. In the feed at `GET /v1/compliance/activities`, the `workspace_member_spend_limit_created` activity, logged when a Claude Code spend limit is created, has these fields:

- `limit_action`: a string giving the action taken when the limit is reached
- `limit_usd`: a number for the limit
- `workspace_id`: the tagged ID of the workspace

Each of them is optional and may be null, so his table columns need to accept empty values. He filters the request with `activity_types[]=workspace_member_spend_limit_created` and maps the three fields to his columns.